**Q: Our entity table just says "Delaware" for one company, with no type. Why won't the tracker simply assign March 1?**

Because March 1 is the corporation deadline, and the company might be an LLC. The entity-compliance skill in Anthropic's corporate-legal plugin says a Delaware LLC is not required to file a March 1 annual report and instead owes an annual tax on June 1. Recording March 1 for an LLC carries two risks: spurious "overdue" flags that mask the actual June 1 exposure, or a user treating the March 1 corporation rule as universal and missing the June 1 LLC deadline. When a Delaware entity has no type, the skill tells Claude to flag it as `type_unknown` and ask you to confirm before computing either deadline.